SEP-1699, the Model Context Protocol (MCP) proposal on SSE polling via server-side disconnect created on 2025-10-22, has reached Final status. It is preserved as a historical record of the design in the form that was accepted. Any change made to the protocol after finalization does not appear in SEP-1699. For authoritative requirements on the Streamable HTTP transport, the current MCP specification and its changelog take precedence over the text of the proposal.